`organization_binding_mismatch` is the reason the API gives for dropping a Claude Fable 5.2 or Claude Mythos 5.2 thinking block sent by an account that neither produced it nor is linked to the producer. The model never receives such a block, though the request succeeds. With the `thinking-binding-controls-2026-08-01` beta header, the response lists each dropped block in `input_transformations` with:

```text
reason: "organization_binding_mismatch"
```

This reporting is available on the Claude API and on Claude Models on Google Cloud (Google managed).